Counsel who have not yet written down their framework are made to articulate it, according to the README of Anthropic's Litigation Counsel Plugin. They do not start from a blank page, because each step comes with a sensible default, such as a 3×3 severity-likelihood grid, and all of it can be edited freeform. The step that does this is the cold-start interview of `litigation-legal`, in the anthropics/claude-for-legal repository.